# Design Note: Acting in the User's Environment While the User Stays in Control

Claude Cowork, a mode of Claude in the Claude desktop app, combines two properties that are worth reading together: it acts on a person's real files and apps, and it keeps that person in charge.

**Scope of the work.** Cowork targets longer-running, multi-step tasks. A typical one touches several tools, takes some time and finishes with a real artifact. Cowork is designed to carry such a task end-to-end.

**Where the work happens.** Cowork operates in the user's environment rather than next to it. Claude reads the contents of the folder the user points it at and writes finished outputs back there. It draws context from the apps the user has connected, such as email, calendar, messaging, drive and CRM. With the user's tools it takes action instead of just describing what should be done.

**How control is kept.** Three behaviors leave the decisions with the user:

| When | What Claude Cowork does |
|---|---|
| Before starting | Shows its plan |
| Before an action that matters (sending, deleting, sharing) | Asks first, by default |
| At any point | Lets the user steer |

Consider a task that ends with emailing a summary to a team. The user sees the plan up front and can redirect Claude midway. Under the default behavior, Claude asks before the message is sent.